Walking backward through the calendar is how a flower wholesaler's sync job finds fresh Claude activity data: try yesterday, discard the failure, try the day before, and repeat until a request succeeds.

The loop throws away the answer. When a client asks an engagement or adoption endpoint of the Claude Enterprise Analytics API for a date that is not yet available, the 400 error names the most recent available day. The job can read that day and request it next. This also beats a fixed schedule, since freshness varies by query and data arrives later when an upstream pipeline runs late.

The named day doubles as a health signal. The typical lag is 1 day. Data still missing well past that lag usually indicates a data pipeline failure on Anthropic's side, and the developer should contact support if the gap persists.